The Claude API's OpenTelemetry feature can emit a span, a single unit of trace data, for each model request and for each tool use that the API runs. The traces cover Messages API requests as well as Managed Agents sessions. You view the spans in your own observability platform, and your application code stays unchanged. Delivery is configured by adding a destination that points the API at the platform's OTLP endpoint.